A business-ready assessment with time and cost projections is the last output of Caylent's database modernization pipeline, written by a summary agent. Upstream of it, a guardrail agent checks every translation before commit, after Claude has converted the active database objects into the target dialect and tested them. Only active objects reach that step, because the whole inventory is first parsed, each object is classified by complexity, and dead code is retired. The system running these stages is Caylent Accelerate.